A TypeScript Agent SDK session running in streaming input mode can switch models or permission modes without starting a new query; outside that mode, neither switch is available. One side effect needs attention: moving an `auto` mode session to a model that lacks auto mode support drops it to the `default` permission mode. Returning to Claude Code's default model takes either `undefined` or `"default"` as the argument. The model switch is `Query.setModel()`, and the permission switch is `Query.setPermissionMode()`.

```typescript
// q is the Query object returned by query(), in streaming input mode
await q.setModel("default");   // same effect as q.setModel(undefined)
await q.setPermissionMode("default");
```